Sketching a weekly cleanup job for a book club app, a developer wants twenty discussion posts checked together. His first draft builds a conversation with twenty separate turns, one per post, and he isn't sure that is the intended shape.

In Anthropic's batch content moderation example for the Claude API, the grouping happens inside the prompt text. The Python function `batch_moderate_messages` joins all the posts and the unsafe categories into one string, `assessment_prompt`, and makes a single `client.messages.create` call. Its `messages` parameter holds exactly one user turn that covers the whole batch:

```python
response = client.messages.create(
    model="claude-haiku-4-5-20251001",
    max_tokens=2048,
    messages=[{"role": "user", "content": assessment_prompt}],
)
```

For the book club, that means one request and one turn for all twenty posts. The approach is intended to cut costs where moderation doesn't have to happen in real time.